A backend developer new to Claude Code needs a database change scripted and the test suite run afterwards. He looks over the tools it uses, sees nothing named for either job, and concludes that he will have to do both by hand.

He doesn't need to. As Claude Academy's course on Claude with Google Cloud's Vertex AI describes it, Claude Code deliberately lacks specialized tools such as "Refactor", "Run Tests", "Install Dependencies" or "Create Migration". What it has are generic ones, including `bash` for running commands, `glob` for finding files, `grep` for searching their contents, and `read`, `write` and `edit` for working with files. Claude Code figures out how to accomplish the specialized tasks by combining these basic tools. The developer can state the goal, such as creating the migration and running the tests, and let Claude Code plan which tools to use.